Halfway through an online course, Leila finds that the Python samples are written for the Claude API, yet her employer reaches Claude through a Google Cloud project. She has started rewriting each sample from scratch.

For Claude Models on Google Cloud (Anthropic managed), two lines change. A Claude API sample begins like this:

```python
import anthropic

client = anthropic.Anthropic()
```

She replaces the import and the client constructor:

```python
from anthropic import AnthropicGoogleCloud

client = AnthropicGoogleCloud()
```

The rest of the sample, including its `client.messages.create` call, stays as written. A model ID such as `claude-opus-5-5` needs no edit either, because this service uses the same model IDs as the Claude API.

One exception applies. A sample that depends on a feature this service doesn't support won't run, so she checks the short list of unsupported features first.